A team behind a document-translation service wants its business customers to get zero data retention (ZDR) on Claude's Covered Models. Before building anything, a developer asks whether sending those customers a link to apply to Anthropic is the right route.

On Claude Platform, that route is for vendors whom Anthropic told that their customers ("end customers") apply directly. Four cases differ:

- A vendor that checks and marks end customers itself follows the process for checking which end customers are eligible instead.
- If end users can't direct or prompt the model, the guidance for that case comes first.
- If the vendor uses a cloud platform, the cloud platform guidance comes first.
- If an end customer also wants Enterprise Frontier Safeguards, the vendor uses the application route for ZDR and a separate onboarding process for Enterprise Frontier Safeguards.